A developer building a note-taking app wants to underline the sentence in a user's note that supports an answer. His first attempt searches the note for similar wording, which breaks when a phrase appears twice.

The Claude API's citations feature returns the position directly. When citations are enabled on a plain text `document` block, a response `text` block can carry a `citations` array whose entries have the type `char_location`. For the document "The grass is green. The sky is blue.", one entry is:

```json
{
  "type": "char_location",
  "cited_text": "The grass is green. ",
  "document_index": 0,
  "document_title": "My Document",
  "start_char_index": 0,
  "end_char_index": 20
}
```

`document_index` tells which document in the request is meant, counting from 0. The two character indices are 0-based with an exclusive end, so this entry covers characters 0 through 19, including the trailing space. `cited_text` holds the passage itself.